Under a maximum expiration policy, an organization on Claude Platform restricts how long its new Developer API keys (the secrets sent with requests to Claude) can last. The Claude Console applies the policy when you create a key. It holds the presets to the policy's maximum, holds custom dates to the same maximum, and doesn't offer **Never**. The expiration that you pick within those bounds is final, because a key's expiration can't be changed after creation.